**Launching on Claude Platform on AWS next week with a brand-new org. What limits do we start with, and does AWS raise them like other service quotas?**

A new organization on Claude Platform on AWS begins on the Start usage tier. AWS quota systems aren't involved: Anthropic manages these rate limits directly, so an increase is something you take up with Anthropic.

Plan for a second constraint as well. Claude Platform on AWS is subject to ramp limits, which cap how quickly your organization's token usage on a given model can grow. That is a limit on the pace of growth, so account for it alongside the Start tier's rate limits when you estimate how fast launch traffic will climb.